"Which class goes in my `catch`?" wonders a developer on a car-sharing club's booking site. The endpoint for agent notifications currently catches every error alike, and the logs cannot tell a rejected notification from an ordinary bug.

The endpoint handles Claude Managed Agents webhooks with the Claude PHP SDK's `unwrap()` method in the `beta` namespace. That method checks the signature against `ANTHROPIC_WEBHOOK_SIGNING_KEY`. It either returns the typed event or throws `Anthropic\Core\Exceptions\WebhookException`, which is the class to name:

```php
use Anthropic\Core\Exceptions\WebhookException;

try {
    $event = $client->beta->webhooks->unwrap(file_get_contents('php://input'), getallheaders());
} catch (WebhookException $e) {
    error_log('Webhook rejected');
    exit;
}
```

With the narrower `catch`, rejected webhooks get their own log line, and unrelated failures in the booking code no longer end up under the same label.